Signed contracts nearing their renewal or expiry date can be collected into one digest through the PandaDoc plugin for Claude. Extracted renewal fields such as renewal action deadline, term lengths and renewal type feed the digest, which reports counterparty, value and days remaining. The skill responsible, according to the plugin's listing in the Claude marketplace, is `pandadoc-renewal-radar`.